"What do we actually get if we add this?" asks Marcus, who leads operations at a driving school. His colleague has proposed linking their scheduling service to Claude, and he wants a list of the parts before he agrees.

The Zeeg plugin for Claude has four parts. The first is the Zeeg connector, which connects to `api.zeeg.me`. The other three are skills, each covering one kind of work that Claude does through the Zeeg MCP tools:

- `agent-tuning` reviews a Zeeg AI phone agent's calls, suggests improvements and applies those that the user approves.
- `booking-operations` books, reschedules, cancels or hands over meetings, marks no-shows and finds open times.
- `crm-hygiene` finds duplicate or incomplete people and companies, fills missing fields and links people to their companies.

Marcus can match the three skills to the school's phone calls, lesson calendar and customer records.